**How to use Claude API context editing without wasting the prompt cache**

Context editing removes old tool uses or thinking from a conversation on the server. Its purpose is to free space in the context window of a long agent loop. It works against prompt caching, because every clear rewrites the cached conversation and forces a new cache write. Anthropic measured a run for its platform docs in which the feature raised the total cost, so configure it to act rarely.

1. Confirm that the loop needs it. A short loop never accumulates enough to reach a clear, and adding the feature there brings only overhead.
2. Set the trigger high, so that clears happen infrequently.
3. Clear in a few large batches. Clearing on every turn repeats the cache rewrite on every turn.
4. Set `clear_at_least`. This parameter is the minimum amount that a clear must remove; when less than that would go, the clear is skipped, since it would not repay the cache write.
5. Leave the trimming to the server if the model runs the preserved-thinking check. That check, run by the Claude models named on Anthropic's Preserved thinking page, compares the conversation as the client sent it. A server-side clear leaves the sent history untouched and does not count as an edit, and the same holds for server-side compaction. If the client removed the same content from its own message array, the check would count it as an edit.

Step 5 gives context editing a second role: on models that run the check, it is the safe way to drop old content from a running conversation.